**Our cost watchdog only fires when a session reports `budget_reached`. Is there any way it misses a budget pause during a workflow run?**

There is one way. When a Claude Managed Agents (beta) session reaches its budget while workflow runs are open, every open run pauses and the session goes `idle`. What it reports depends on whether a tool call is waiting:

- No tool call is waiting: `idle` with `budget_reached`.
- A tool call is also waiting: `idle` with `requires_action`.

A workflow run is the execution of a program the agent wrote to run many agents, and any of its threads can have a tool call waiting on your client. A watchdog that matches only `budget_reached` stays silent in the second case, so don't read `requires_action` as proof that the budget has room left.